**What does Claude Code do if a write to an ordinary-looking path lands on a protected path because of a symlink?**

It treats the write according to its real destination. If a write passes through a symlink and resolves to one of Claude Code's protected paths that the requested path doesn't name, the result is the protected-path outcome for whichever permission mode you're in.

There is one exception. Where a protected-path write would normally go to the classifier, which reviews actions in your place in auto mode, this write prompts you instead.

Such writes arise when a directory along the path is a symlink, or when a Bash or PowerShell command writes the file. The Edit and Write tools refuse outright if the requested path is itself a symlink.